When a customer asks for a better price at a higher quantity, an earlier delivery, or the removal of a finish such as anodize, the quote they already hold is the one that gets revised, and a change record is kept alongside it. No fresh quote is started. Claude receives this instruction under the heading "A counter is not a new quote" in `revisions.md`, a reference file of the Claude for Manufacturing plugin's `quote-build` skill.